How were similarly situated employees treated when they had not engaged in protected activity, and how near in time was the protected activity to the adverse action? A whistleblower retaliation investigation addresses the first question with comparator data and the second with a timing analysis. Both are items on the ten-item whistleblower sources checklist, a template that Claude draws on under the internal-investigation skill of the employment-legal plugin, published in Anthropic's claude-for-legal GitHub repository.